**Q: I assumed `analytics.projects` and `analytics.apps.chat.projects` in the Anthropic Python SDK were aliases for one endpoint. Can I use whichever is shorter?**

They are separate methods with separate paths and item types, so they aren't interchangeable. Both are in the beta namespace.

`client.beta.organization.analytics.apps.chat.projects.list(**params)` calls GET /v1/organizations/analytics/apps/chat/projects and returns `SyncPageCursor[BetaAnalyticsProjectActivity]`.

`client.beta.organization.analytics.projects.list(**params)` calls GET /v1/organizations/analytics/projects and returns `SyncPageCursor[BetaAnalyticsSessionProjectActivity]`.

The type names are easy to swap by accident. The method with the longer path, under `apps.chat`, has the shorter type name, `BetaAnalyticsProjectActivity`. The shorter `analytics.projects` method has the type with `Session` in its name.